A farm-equipment dealer's parts assistant was built on a 0.x release of the Python SDK for Claude, and the version has been pinned ever since. Now the developer wants the agent to cross-check hundreds of service manuals in parallel. He adds the new setting, and the type checker rejects it:

```python
multiagent={"type": "multiagent_20261001", "workflows": {"type": "enabled"}}
```

The block is correct; the SDK is too old. It enables dynamic workflows in Claude Managed Agents (beta), where an agent writes and runs a workflow over many agents. The Python SDK has types for the feature from version 1.13.0 onward, so any earlier release, whether 0.x or 1.x, needs an upgrade. After moving to 1.13.0 or later, he gets `BetaManagedAgentsMultiagent20261001Params` for the block and types for every `workflow_run.*` event. He should not cast the block or silence the checker to stay on the old version.